# A conversation about when web tool mistakes surface

Two developers are discussing a project that moved from the Messages API web search and web fetch server tools to Claude Managed Agents.

**Priya:** Our old requests carried the domain filter each time. Where does it go now?

**Tomás:** On the agent, once, in the `web_search` or `web_fetch` entry of `agent_toolset_20260401`. The names `allowed_domains` and `blocked_domains` carry over, but a list tops out at 64 entries and `web_fetch` domains cannot include a path. `max_uses`, `citations` and `cache_control` don't exist on these tools.

**Priya:** When do I learn that a list is wrong?

**Tomás:** When you create or update the agent, or create or update a session with `tools` in the request. You get a 400 `invalid_request_error` whose message names the list and the index, counted from zero. `allowed_domains.0: IP addresses are not supported...` means the first entry.

**Priya:** So well-formed hostnames always pass?

**Tomás:** Not always. The same validation includes provider-dependent rejections. Anthropic's crawler may be barred from a domain, a `timezone` may be invalid as an IANA name, or `user_location.country` may be unsupported, in which case the message ends `not a country the search provider supports`.

**Priya:** And once the agent saves, I'm done?

**Tomás:** There's a second check. Each session looks at the configuration again when it first initializes the tool. If something accepted earlier has since become invalid, the session emits `session.error` and goes `idle`. It won't retry, so your client should watch for that event.